**My first draft of a skill is written. I plan to try it and fix whatever breaks. Is that enough?**

It's close, but don't limit yourself to the breakages. A first draft of an Agent Skill usually needs refinement, and the way to refine it is to run it against real tasks and feed every result back into the creation process, the successful runs as well as the failures. Go through those results with three questions. What triggered false positives? What did the skill miss? What could be cut? Note that the third question is about removing content, so a revision of `SKILL.md` can involve deleting instructions as well as adding the ones that were missing.